A university research group's administrator, Daniel, enabled email-named AWS sessions. Some visiting researchers' Claude requests then stopped going through the Amazon Bedrock upstream, while everyone else's worked.

The Claude apps gateway names each developer's AWS session from a claim, a field in their token. If a developer's token lacks the claim that `session_name` names, their requests aren't sent through that upstream. The operator log says so and suggests two fixes: switch to `sub`, or set `oidc.email_claim`.

Choosing `sub` names sessions by user ID instead of email:

```yaml
    assume_role:
      role_arn: arn:aws:iam::123456789012:role/claude-gateway-bedrock-user
      session_name: sub
```

Daniel edits the upstream in `gateway.yaml` and restarts, since the gateway reads the file once at startup. Per-developer session names require a gateway running Claude Code v2.1.281 or later.